**Q: Leadership wants a short rundown of an incident, and I'd prefer not to write it from scratch. Does the Rootly plugin for Claude have something for that?**

It does: `brief`. This part of the Rootly plugin generates a concise stakeholder brief for an incident, in the form of an executive summary. The summary covers four things: the incident's key details, its impact, its timeline and its current status. Someone reading it can see what the incident is, what it affected, the order in which events happened and where things stand now.